`CLAUDE_CODE_ACCESSIBILITY` is a Claude Code environment variable for people who use screen magnifiers such as macOS Zoom. With the value `1`, it makes Claude Code keep a terminal cursor visible. That cursor follows the input caret, and it also follows the highlighted row in menus and panels such as `/config` and `/plugin`.